**Q: House palette for the small-business plugin's artifacts? And can I swap the status colors for brand colors?**

Anthropic's small-business plugin defines its house default palette as CSS custom properties, including these:

```css
:root {
  --ink: #17211F;
  --paper: #F4F3EE;
  --paper-raised: #FFFFFF;
  --line: #DEDCD1;
  --accent: #0B6B5C;
  --amber: #B9781F;
}
```

`--ink` is primary text, `--paper` is the page background, and `--paper-raised` is for card surfaces. `--line` draws hairline borders, `--accent` is the ledger-teal primary accent, and `--amber` is a secondary accent that signals "review this." The status colors stay put: the semantic tokens `--good`, `--warn` and `--critical` are separate from the accent, and the style guide says they are never repurposed for branding.